Who may receive a device, and how the procedure is prepared, performed and followed up, are answered by a summary of the Instructions for Use (IFU). That summary runs through indications, contraindications, warnings and precautions, then pre-procedure requirements, procedure steps, post-procedure care and device settings or parameters. The device's intended use accompanies it, as do requirements for training investigators and site staff, for certification and, where applicable, for proctoring. All of this belongs to the device version of Section 6.1 in Anthropic's clinical-trial-protocol skill (anthropics/healthcare on GitHub).